Speed and cost share a lever in Claude apps. Where latency is what limits a product, the amount of generated text matters twice, once on the bill and once in how long the user waits, and streamed tokens are latency that the user perceives directly. For such a product, a cost search should give higher priority to prompt changes that shrink output, known as output-token prompting.